Two parts of one Claude API request can be handled differently. Message content, meaning prompts and responses, falls under HIPAA safeguards for protected health information (PHI). A tool's schema takes another path: it is compiled, then cached on its own, without equivalent PHI protections. Anything written into the schema ends up on that second path, which explains the rule that PHI must never appear in schemas used with strict tool use, the mode set by `strict: true`.